**Draft team policy: issuing Console Admin API keys**

This policy covers Console Admin API keys, the stored secrets that let programs manage our Claude Console organization. Each rule is followed by the platform behavior behind it.

**Rule 1. Requests go to an organization admin.** Creating a key requires the admin role in a Claude Console organization. An individual Console account has no ability to create one.

**Rule 2. The request says whether the key must read the Activity Feed.** The feed belongs to the Compliance API, which has to be enabled before the key is created. A key made earlier than that can't read the feed, and the fix is to replace it with a new key.

**Rule 3. Requests for a "read-only" or "billing-only" key are returned.** The Console offers no scopes for this kind of key. On the Admin keys page (`platform.claude.com/keys/admin-keys`), the admin clicks **Create admin key**, enters a name, selects a key expiration, and clicks **Add**. The key then manages the organization in which it was created.

**Rule 4. The list of creators and holders stays short.** If the Safety Cases API is available to our organization at the moment a key is created, that key can read our Safety Cases and respond to them. This access can't be left out, so the safeguard is to limit who creates and holds keys.

**Rule 5. The secret goes straight to the secrets manager.** It starts with `sk-ant-admin01-` and is shown in full only once. The admin copies and stores it before leaving the page.